A freelance developer is registering a plugin in the project's catalog and must say where its files are. Her first attempt points up to a parent folder, and her target folder has no manifest yet.

Both choices break rules in `anthropics/claude-for-legal`. Two marketplace invariants from `claude-plugins-official`, checks layered on top of schema validation, govern a plugin's `source` field in the marketplace manifest.

Invariant I8 covers vendored sources, those written as `"./<dir>"`. Each one must point at a directory that contains `.claude-plugin/plugin.json`, the plugin's own manifest. She needs to create that file in her folder.

Invariant I9 covers the text of the value. A `source` path or URL must contain no shell metacharacters and no `..`, so her reference to the parent folder is not allowed. A path of the form `"./<dir>"` that leads to a directory holding the manifest satisfies I8.